# Troubleshooting MCP sampling: the client did not do what the server asked

These entries are for authors of Model Context Protocol (MCP) servers that use `sampling/createMessage`, the request through which a server has the client sample an LLM. They apply to protocol version 2026-07-28, where sampling is deprecated under SEP-2577 but remains specified for at least twelve months.

**The client returns an error after `tools` was added.** The `tools` parameter lists `Tool` objects that the model may use while generating. A client that has not declared `ClientCapabilities.sampling.tools` MUST return an error when it receives that field. Check the client's declared capabilities, and leave `tools` out if the capability is absent.

**The error persists after `tools` was removed.** Look for a leftover `toolChoice`. That parameter controls how the model uses tools, and it triggers the same mandatory error when `ClientCapabilities.sampling.tools` is undeclared. This holds even when it carries its default value, `{ mode: "auto" }`, since the rule concerns whether the field is provided.

**A different model answered than the one named in the hints.** This is allowed behavior. `modelPreferences` records the server's preferences only. The client picks the model at its full discretion and MAY disregard them.

**The system prompt seems to have had no effect.** `systemPrompt` is the prompt that the server wants used for sampling. The client MAY rewrite it or leave it out entirely.

**Fewer tokens were sampled than `maxTokens` allowed.** This required number is a requested maximum that guards against runaway completions. The client MAY stop at a lower count than the server requested.